No action is required from a workspace that held the discounted Team plan before August 27, 2026. Its charges after that date switch on their own to the new pricing of the Claude Team plan for scientists, which also covers seats it adds after August 27, 2026, and Anthropic emails the specifics to the workspace admin. A group applying the discount to a standard Team plan for the first time is a different case: it must complete the application flow and be verified first.